**Someone told me Anthropic's prompt engineering tutorial also comes as a spreadsheet. True?**

It does. Besides the copy in the anthropics/courses GitHub repository, Anthropic's Prompt Engineering Interactive Tutorial exists on Google Sheets, where it uses Anthropic's Claude for Sheets extension. The tutorial's README links to that spreadsheet and says, "We recommend using that version as it is more user friendly." The Sheets edition of the tutorial is a separate document from the answer key, which is also hosted as a Google spreadsheet and linked from the same README.